# Routing logic for each response on a compacting message thread

A Python client that combines Claude API message threads, async tools and threshold compaction (beta) has four possible next moves after a response. Threshold compaction summarizes the conversation into a `compaction` block at a token trigger. On a thread, requests send the `compact_20260112` edit with `pause_after_compaction` set to `true` and no `instructions`, plus the beta headers `message-threads-2026-08-12` and `compact-2026-01-12`.

```python
def next_step(response, call_running: bool) -> str:
    block = next((b for b in response.content if b.type == "compaction"), None)
    if block is None:
        return "continue the thread"
    if block.content is None:
        return "recover: no summary"
    if call_running:
        return "leave the thread"
    return "create a new thread from the block"
```

The function looks for the block first because `stop_reason` is unreliable as the only signal. The API halts at the trigger even without a summary, and the block's `content` is then `null`, with `stop_reason` equal to `"compaction"` or, when safeguards blocked the summary, `"refusal"`.

The running-call test sits between the `content` check and the create request, and it repeats at every block. To compute `call_running`, go through your own record of all messages sent on the thread, the request that hit the trigger included, and look for a call whose latest `tool_result` has `status: "running"`.

"Leave the thread" means sending the full conversation without `thread`, with the edit still present: the earlier messages first, then the `compaction` block. Requests go on that way until a later block arrives with a summary and no call running at it. That block seeds the new thread.

The "recover" branch needs the same value. While a call is running, a summary that you write yourself isn't an option there.